Hikers ask a trail-guide app about routes, and its material is mixed: park brochures as PDFs, ranger notes as text files, and lists of waypoints. The developer wants every answer backed by evidence, ideally including the spot on a brochure's map.

Citations on the Claude API covers the written material but not the map. The feature supports three document formats: PDFs, plain text and custom content documents, in which the developer supplies a list of content blocks. Brochures go in as PDFs, ranger notes as plain text, and waypoint lists as custom content, each with `citations.enabled=true`.

With any supported model, `claude-opus-5-6` included, Claude can cite text but not images, and that limit includes images inside PDFs. The API extracts a brochure's text and makes it citable, but no citation points to the map. Details that appear only on a map need a written version to be citable.